Six columns matter most when Claude checks how a crypto organization's transactions are being mapped to accounts on Tres Finance. Amounts sit in `Debit` and `Credit`, and the other four are `Line Amount Type`, `Chart of Account Name`, `COA Mapping Rule` and `Is Well Configured?`. They belong to a workbook with two sheets, `raw_data` and `Chart of Accounts Summary`. That workbook is the presync report XLSX, which the TRES Finance plugin's `tres-erp-rule-suggestions` skill exports and analyzes in its optional Step 1.5.